**Shortest end-to-end smoke test of a Managed Agents session using only `ant`?**

*`$AGENT_ID` and `$ENV_ID` are already set in my shell.*

Three commands cover it: create the session, send a message, list the events.

```sh
SID=$(ant beta:sessions create --agent "$AGENT_ID" --environment-id "$ENV_ID" --title "Task" --transform id -r)
ant beta:sessions:events send --session-id "$SID" \
  --event '{type: user.message, content: [{type: text, text: "Summarize X"}]}'
ant beta:sessions:events list --session-id "$SID" --transform 'content.0.text' -r --format json
```

`--transform` extracts fields with a GJSON path: the bare session ID in the first command, the text of each event's first content item in the last. The `beta:` prefix sets the right `anthropic-beta` header automatically.

For live output, open `ant beta:sessions:events stream` before the send, because it delivers only events emitted after it opens.